# Decision guide: what to ask and check for Zoom web join errors

The partner-built Zoom plugin for Claude, published in Anthropic's knowledge-work-plugins repository, names three common root causes for join timeout and browser restriction errors in the Zoom Meeting SDK for web. This guide sets those causes beside the questions and checks that the plugin's timeout reference recommends.

**When the user may be on a managed network.** Ask whether they sit behind a corporate proxy, VPN or firewall, and whether the failure also happens on a clean network such as a mobile hotspot. One common cause is a network block, where organization policy stops WebSocket, media or Zoom domains. If the setting is an enterprise environment, the reference's fourth debug step is to ask for the organization's allowlist policy for Zoom web traffic.

**When SDK resources may be broken.** CSP (Content Security Policy) or proxy rewriting can break SDK resources, which is another common cause. The third debug step is to use the DevTools Network tab to verify that the page and SDK assets load with no 4xx or 5xx responses.

**When the failure is in a development environment.** Consider mixed content or non-HTTPS, the cause that the reference ties to dev environments.

**In any report.** The remaining quick questions are which browser and OS are involved, whether ad blockers or privacy tools are enabled, and whether the app uses Client View or Component View, the two views of the web SDK.